**Where the `*` belongs in a Bash permission rule**

The `*` in a Claude Code Bash rule should come after the subcommand, the word that determines what a program does. In `git log --oneline main`, `git` is the program and `log` is the subcommand. Claude Code matches everything before the first `*` as written, so those words set the rule's limits. An allow rule with `*` before the subcommand, such as `Bash(git * main)`, produces a warning at startup.

```
Bash(git log *)    allows only git log commands
Bash(git *)        allows every git command
```